**Connecting to Microsoft 365 from the device**

Running entirely on the device is an option for the connector that links Microsoft 365 to Claude Desktop, according to Anthropic. The statement applies to the beta of Claude Desktop for organizations that use the app through AWS, Google Cloud, or Microsoft Foundry, announced on June 22, 2026. Anthropic listed this Microsoft 365 connector next to the app's rollout options for IT teams, which include an offline installer.